**Q: Am I right that I can list the credentials on a Claude Tag Bundle but can't read the secret values back out?**

That's right. Anthropic's beta Organization API has two endpoints for reading a Bundle's credentials, and neither returns a secret:

```
GET /v1/organizations/claude_tag/bundles/{bundle_id}/credentials
GET /v1/organizations/claude_tag/bundles/{bundle_id}/credentials/{credential_id}
```

The first is List Bundle Credentials, which lists the credentials the Bundle holds, newest first by `created_at`. The second is Get Bundle Credential, which returns the one credential named by `credential_id`. You can use them to see which credentials a Bundle has, but fetching a credential individually does not reveal the secret any more than listing does.